The nightly import job at a logistics firm uses more RAM the longer it runs, and the data engineer who owns it wants a reusable list of things to check. Anthropic's guide "Using CLAUDE.md files" (November 25, 2025) includes an example custom slash command for Claude Code, meaning a saved prompt kept as a markdown file in `.claude/commands/`. The file, `performance-optimization.md`, has a section devoted to his problem:

```markdown
### Memory Management
- Memory leaks or retained references
- Loading entire datasets when streaming is possible
- Excessive object instantiation in loops
- Large data structures kept in memory unnecessarily
- Missing garbage collection opportunities
```

With the file saved, he can run `/performance-optimization` on the import code. The prompt then asks Claude to look for these five problems, including whole datasets loaded where streaming would work and objects created repeatedly inside loops.